**Finish setup** is the button that leads to the Enterprise Frontier Safeguards (EFS) terms after your company has applied for the beta on Claude Platform on AWS. You know an application exists when the Verification Portal's **Enterprise Frontier Safeguards** card shows **View**. Check the application's page and click **Finish setup** if it's there. If it isn't, wait for the decision. Ask your Anthropic account team or contact support if the portal won't open or nothing explains your missing access.